**Claude Managed Agents: session runtime as a billing dimension**

Claude Managed Agents bills a session on two dimensions, tokens and session runtime. Runtime is the simpler of the two: $0.08 USD per session-hour, measured to the millisecond. These rates do not hold on Amazon Bedrock, where AWS bills the usage.

A session's status decides whether the meter moves:

| Status | Counts toward runtime? |
| --- | --- |
| `running` | Yes |
| `idle` | No |
| `rescheduling` | No |
| `terminated` | No |

The `idle` status covers the ordinary pauses of interactive work, when the session waits for the developer's next message or for a tool confirmation. Async tools are the exception. A session that uses them keeps the `running` status for as long as other work continues, even if one tool call is waiting for an answer, so that waiting period is billable.

The runtime charge also stands in for another one. Code execution has a container-hour billing model, and inside Claude Managed Agents session runtime replaces it. No container hours are added on top of the $0.08 hourly rate.

A one-hour coding session on Claude Opus 5.6 shows the scale. At $4 per million input tokens, 50,000 input tokens cost $0.20. At $20 per million output tokens, 15,000 output tokens cost $0.30, which is more than the input despite the far smaller count. The hour of runtime adds $0.08, the smallest of the three items, for a total of $0.58 USD.